Ten retries is Claude Code's default ceiling for an API request, and fifteen is the most it accepts unless `CLAUDE_CODE_RETRY_WATCHDOG` is set on v2.1.199 or later. Retries don't share one timeout: every attempt starts a fresh wait for response headers, as long as `API_TIMEOUT_MS` allows. A Python Agent SDK application that wants a different ceiling sets the environment variable `CLAUDE_CODE_MAX_RETRIES`, here alongside the per-attempt timeout.

```python
from claude_agent_sdk import ClaudeAgentOptions

options = ClaudeAgentOptions(
    env={
        "API_TIMEOUT_MS": "120000",
        "CLAUDE_CODE_MAX_RETRIES": "2",
    },
)
```